**Raising a spend limit from inside a smart report**

*A colleague said she bumped someone's spend limit straight from a Claude Enterprise smart report. I view the same kind of report and can't do it. What am I missing?*

The Recommendations section of a smart report identifies people whose work is being held back by their spend limit, but raising that limit from the report takes two conditions together. You need billing permission, and you need to be using the report's attributed view, where member names are revealed in place of "User." If either is missing, you can't make the change from the report. Revealing names depends on the organization's "Allow attribution to individual users" toggle being on. It's off by default, and each reveal is logged.